A cryptographer knows that long Claude Code conversations can be compacted. Before committing hours to a proof attempt, he asks how the coordinating session would keep its place if that happened mid-run.

The `/math-proof:siege` skill of the math-proof plugin has Claude rewrite `DIR/state.md`, in the run directory, after every step. The file holds the protocol, settings, current phase, attempt counters and a growing one-line-per-step log. Each round's plan line records the wave cap passed to the check command. Each wave's line records the worker type launched and the last TOTAL line of result counts, for example:

```
cap 10, math-proof-worker-deep ×9, answered 8, partial 1, no answer 0
```

The skill calls this file Claude's only memory if the conversation is ever compacted, and tells Claude to read `state.md` and `SKILL.md` again when unsure where it is.